**My CLAUDE.md has one sentence: "Read AGENTS.md for project instructions." That's enough for Claude Code to load it, isn't it?**

Not reliably. A sentence like that loads nothing by itself, so Claude sees `AGENTS.md` only if it decides to open the file. The `CLAUDE.md` also works against you, because by default its presence stops Claude Code from reading `AGENTS.md` directly.

You have two fixes. Delete the `CLAUDE.md`, and Claude Code v2.1.277 or later reads `AGENTS.md` on its own when no other `CLAUDE.md`, `.claude/CLAUDE.md`, or `CLAUDE.local.md` is in the working directory or above it. Or swap the sentence for a real import:

```markdown
@AGENTS.md
```